**Work missing in Claude Science after moving the data folder**

Missing work after a data folder move has a specific explanation in the Claude Science app under WSL (Windows Subsystem for Linux). The folder ended up nested within `~/.claude-science`, still under its original name. A second move is the thing to avoid here. Leave the folder where it landed and get in touch with Claude support. This applies to the closed standalone app, whose access stopped on December 16, 2026, or on January 8, 2027 for Enterprise.